A university's software administrator doesn't want to change the model behavior for thousands of staff overnight. He would rather try automatic model selection himself, then pilot it with the library team.

Auto, the beta model router in unified Claude for Enterprise plan organizations, supports both stages through the setting "Auto model for unified Chat and Cowork." For the admin trial, he chooses "Owners and Admins only," or chooses "Default for specific roles" and selects Owners, Admins, or both. For the pilot, he turns Auto on for a custom role. If no custom role exists yet, he creates one and adds the librarians to it first, then selects it under "Default for specific roles" and saves. The pilot group gains access to Haiku 5.5, Sonnet 5.5, and Opus 5.5 in unified Claude, overriding that role's model and effort entitlements on those models.